**Forum answer: "My users define their own fields. Can Claude return them as JSON?"**

> My app lets each customer choose which fields to extract from support tickets, so I have no fixed type to compile against. We may use more than one cloud. What should I use?

Use Claude structured outputs with a raw JSON schema. You include a schema in the request's `output_config.format`, and the response follows it. Plain JSON is the intended route when code assembles the schema at runtime, as yours does, or when it comes from a file or an OpenAPI spec.

Have your schema generator set `additionalProperties` to `false` on each object that it emits, including objects nested inside others.

On the cloud question, the feature has stable status in each of these places:

- Claude API
- Claude Platform on AWS
- Amazon Bedrock, and Amazon Bedrock (bedrock-runtime)
- Claude Models on Google Cloud, Anthropic managed or Google managed
- Microsoft Foundry

Model choice is wide too. Apart from several Claude 4-generation models, such as claude-opus-4-8 and claude-sonnet-4-6, the supported list has three Opus IDs (claude-opus-5-6, claude-opus-5-5, claude-opus-5), three Sonnet IDs (claude-sonnet-5-6, claude-sonnet-5-5, claude-sonnet-5) and one Haiku ID (claude-haiku-5-5). It also has three Fable IDs (claude-fable-5-2, claude-fable-5-1, claude-fable-5) and four Mythos IDs (claude-mythos-5-2, claude-mythos-5-1, claude-mythos-5, claude-mythos-preview).